The Docker Compose procedure for replacing a Claude Enterprise MCP tunnel's connect token has three steps: store the new token, start a second tunnel client, and stop the old tunnel client. Run all three in one shell, from the install's deployment directory. For a short time the host runs two clients, so the tunnel must be below its tunnel client limit before you begin.